**Deciding what may sit on a Claude Code runner host**

Before putting data or credentials on a self-hosted runner host, check that everyone able to start a session there is permitted to read them. That group covers all members of your Anthropic organization. Where an Owner has routed Claude Tag channels to the environment, it also covers whoever the Claude Tag access setting lets in, which defaults to the whole connected Slack workspace, including people without a Claude account. The group is this wide because Claude Code self-hosted environments (Team and Enterprise public beta) have no per-environment access control on dispatch.